**How to attest that a Compliance API export run is complete**

An Activity Feed export from the Claude Compliance API arrives with no built-in proof of completeness. The list endpoints return neither a `total_count` field nor a checksum, so your pipeline has to produce its own evidence.

1. **Page through the whole range.** Continue until `has_more` is `false`. A correctly paginated traversal returns every activity at least once.
2. **Deduplicate as you store.** Delivery is at-least-once. If a run fails partway and you retry, activities already in your store can arrive again, so use the activity `id` field as the deduplication key.
3. **Write a run log.** Record the starting cursor, the terminal `last_id`, the number of records exported, the run timestamp, and the `request-id` of the final page.
4. **Attach provenance to the records.** For chain of custody, keep four pieces of metadata with the exported data: the source endpoint, the query parameters, the run timestamp, and a content hash of each record.

Do not add a step that judges completeness from activity volume. The `claude_*_viewed` activity types, such as `claude_chat_viewed`, follow each app's loading pattern. A period that has chat messages and no `claude_chat_viewed` activities is therefore not, taken alone, evidence of missing data. The checks to rely on are the paginated traversal itself and an overlap or reconciliation pass.

Steps 3 and 4 cover different things. The run log documents the traversal as a whole, while the provenance metadata documents where each record came from and what it contained when exported.